Tomás, a backend engineer, has a free Pinecone API key and wants a place to store vectors that Claude will later answer questions from. He also needs to say which cloud and region will host it.

The Claude Cookbook's February 2024 notebook "Retrieval-augmented generation using Pinecone" handles this in two short pieces of Python. The first creates the Pinecone client from the key. The second builds an index specification, the object that defines the cloud provider and region where the index is deployed.

```python
from pinecone import Pinecone

pc = Pinecone(api_key=PINECONE_API_KEY)

from pinecone import ServerlessSpec

spec = ServerlessSpec(cloud="aws", region="us-west-2")
```

Here `PINECONE_API_KEY` holds his key, and the example deploys to AWS in `us-west-2`. Tomás then passes `spec` along when he creates the index through `pc`.